**I'm new to this. Where do I find my Console organization's ID for the self-hosted Agent Proxy, and will everything work once I add it?**

Your Claude Console organization's ID is shown at platform.claude.com/settings/organization. Copy the full UUID into `SELF_HOSTED_AGENT_PROXY_EXTRA_ALLOWED_ORG_IDS`, the variable that names other organizations whose API keys programs in sessions may use, on every copy of the proxy, then restart the proxy. List only organizations you control, because all sessions behind the proxy can send data to them.

Not everything is guaranteed to work afterward. Some calls made with a listed organization's key can still fail. If a program depends on those calls, run that program outside the session.